Each filing analyst in The Research Desk workshop app is an agent assigned to one ticker, and it uses the multiagent feature of Claude Managed Agents. The analyst coordinates two sub-agents: a financials extractor and a risk analyst. Its work is also graded through the Outcomes feature, because every analysis runs as `user.define_outcome` against the rubric stored in `prompts/analyze_rubric.md`.